**Defaulting a missing value to "Public"**

A brewery group's developer imports claude.ai upload records into a searchable index. When a record has no classification data, the import fills in "Public." A reviewer spots a recipe PDF from a project indexed that way, although the original is marked Confidential.

An absent or `null` `purview_sensitivity_labels` field in the Compliance API means only that Anthropic recorded no answer about Microsoft Purview sensitivity labels, which are in beta for Claude Enterprise organizations. Causes include an organization that doesn't get labels, an upload from before labels were on, and some ways of adding a file.

For project files, the field is always absent or `null` in file metadata and chat messages. A file without the field can still have a label, and the Activity Feed might show it. Store "unknown," then look for the matching `claude_project_file_uploaded` activity.